**Q: I'd heard that a company set up language servers across its whole org before rolling out Claude Code, because of its C and C++ code. Did that happen?**

Yes, according to Anthropic. Its May 14, 2026 article on large codebases reports that one enterprise software company it worked with, which it does not name, deployed language server protocol (LSP) integrations org-wide before its Claude Code rollout. The company's specific goal was to make C and C++ navigation reliable at scale. LSP is the technology behind IDE features such as "go to definition" and "find all references," and it gives Claude symbol-level precision in place of pattern-matching on text, which can land on the wrong symbol.